Lucia's code review agent hands parts of a job to helper agents, and all the replies land in one long transcript. Reviewers can't tell which lines came from the main conversation and which came from a helper.

In the Python Agent SDK these helpers are subagents, and the `parent_tool_use_id` field on `AssistantMessage` (the assistant response dataclass) separates their output. It is `None` for main-session messages. For a subagent that Claude started, it holds the ID of the tool call that first started that subagent.

```python
if isinstance(message, AssistantMessage):
    if message.parent_tool_use_id is None:
        main_thread.append(message)
    else:
        subagents.setdefault(message.parent_tool_use_id, []).append(message)
```

With `main_thread` as a list and `subagents` as a dict, this code groups each subagent's replies under the tool call that launched it. Lucia can then display every group as its own section beside the main conversation.